Nobody has touched the code of a wedding seating-chart assistant in weeks, yet every call it makes to Claude now comes back with HTTP 402. The developer starts reading through recent commits for a bug that isn't there.

On the Claude API, a 402 carries the error type `billing_error`. It reports an issue with billing or payment information, so the place to look is the account's payment details and not the request body or the endpoint path.

Where those details live depends on how the app reaches Claude. The usual place is the Claude Console at https://platform.claude.com. A team using Claude Platform on AWS checks its payment details in AWS Marketplace instead.

A practical change for the seating-chart app is to route `billing_error` responses to whoever manages payment, with a note on which of the two places to open.